With ten minutes left in the session, a startup founder can't tell which part of her setup broke and has no time to trace it.

Agent Battle, the 45-minute Claude Managed Agents workshop in anthropics/cwc-workshops, covers this in its `/cwc-fix` command under "When in doubt":

```bash
./setup.sh --restart && rm -f .agent_cache.json
```

The command calls this the universal fix. It produces a fresh world, a fresh bot, a fresh relay registration (the bot's link to the event server) and a fresh agent, and takes about 30 seconds. Because the world is fresh, she starts again in a new Minecraft world. Afterward she re-runs her agent:

```bash
python3 my_agent.py
```